**I assumed Claude Code loads my mTLS certificate once at launch and never looks at it again. Is that correct?**

No. Claude Code does read the mutual TLS (mTLS) client certificate and key at startup, from the paths in `CLAUDE_CODE_CLIENT_CERT` and `CLAUDE_CODE_CLIENT_KEY`, but it reads both files again every time it applies settings. One case is your organization changing the `env` block in managed settings while your session is open: Claude Code applies the settings and reloads the certificate and key along with them. From v2.1.232, a connection-level error on an API request also triggers a re-read by default. The OTLP telemetry exporters are an exception and keep the certificate they loaded at first use.